Dele runs a nightly job that prunes old skill revisions. At the moment it logs only the word "done" after each request, and he would like each log line to record what the server says it removed.

The job uses the Claude API's Delete Skill Version endpoint (beta API reference), `DELETE /v1/skills/{skill_id}/versions/{version}`. The endpoint returns a `BetaDeletedSkillVersion` object. The example response for status 200 looks like this, with placeholder values:

```json
{
  "id": "id",
  "skill_version_id": "skill_version_id",
  "type": "skill_version_deleted"
}
```

Three fields appear in it: `id`, `skill_version_id` and `type`. Dele changes the job to parse the body, confirm that `type` equals `skill_version_deleted`, and write `id` and `skill_version_id` to the log so that every entry is traceable to a specific deletion.